**Q: Started the self-hosted Claude Managed Agents server. API calls work locally but not from another machine. Default bind address? Any other ports?**

By default, the server accepts API requests on `127.0.0.1:8400`, an address that only the same machine can reach. That default would account for what you're seeing. Set `server.addr` to change the address and port. All API requests arrive on that one address and port.

The server can open two more listeners, and each stays off until you turn it on. One is the Prometheus metrics endpoint. The other is the listener for the egress gateway, an optional proxy between your sandboxes and the internet.